Priya maintains a hook that posts a note to her team's chat whenever Claude Code finishes a database migration. She often steers these sessions from elsewhere, and teammates keep asking which session did the work, so she has been pasting URLs by hand.

Claude Code already hands her script the identifier. While a session has an active Remote Control connection, Claude Code sets `CLAUDE_CODE_BRIDGE_SESSION_ID` in Bash tool and hook command subprocesses. It holds the session's ID in `session_` form, which matches the ID in that session's `claude.ai/code` URL, so the hook can point back to the session that ran it.

```bash
echo "Migration run by session $CLAUDE_CODE_BRIDGE_SESSION_ID"
```

The variable is removed when the connection ends, so her script should handle it being absent. It needs Claude Code v2.1.199 or later. For cloud sessions, the script should read `CLAUDE_CODE_REMOTE_SESSION_ID` instead.